**Release Managers for the Model Context Protocol Specification**

SEP-3398, titled Release Cycle Updates, is a Process proposal for the Model Context Protocol (MCP) that was created on 2026-09-17 and accepted on 2026-10-14. It assigns two people to every specification release: a primary release manager and a secondary release manager.

*Selection.* Candidates come from the Maintainers and nominate themselves. A candidate is chosen when more than half of all eligible Core Maintainers (CMs) vote in favor.

*Rotation.* The role spans two cycles. A manager spends the first as secondary and the next as primary, and the CMs pick the incoming secondary before planning for the following release starts. When a manager becomes unavailable, the CMs fill the seat by the same self-nomination and vote, then record the revised assignments.

*Access.* Both managers receive what their duties require from the Core Maintainers: repositories, release tooling, the review queue and communication channels. Both are also invited to all CM meetings.

*Duties.* Accountability rests with the primary for seven areas:

- the release calendar
- review scheduling
- scope tracking
- freeze coordination
- SDK readiness
- publication
- communication

The secondary takes part in that work, keeps up the queue and the handoff notes together with the primary, and learns the release procedures along the way.

*Limits.* The role is one of coordination. Release managers organize decisions and escalate them, but the power to accept a SEP (a numbered MCP proposal) or to grant an exception stays with the roles that SEP-3398 names for those purposes.